When joining fails in a Zoom Video SDK for Web app, the Zoom plugin's video-sdk/web skill traces three common causes to their error messages. A host who hasn't started yet produces `Session does not exist`; the remedy is a "waiting" message and a retry. A user who refused camera or microphone access produces `Permission denied`, which calls for asking for permission once more. An expired or malformed JWT signature needs to be replaced with a newly generated one, and it appears as `Invalid signature`.